After a platform change, Renée's cloud sessions lost access to the shared fixtures folder that her repository's settings list. Her operations colleague had restarted the Claude Code self-hosted runner, the process that executes those sessions on company hosts, with `--trust-workspace false`.

That value makes the runner ignore a repository's `permissions.allow` and `additionalDirectories`. It also ignores the repository's hooks on v2.1.319 or later, and its `model` and access-granting `sandbox.*` keys on v2.1.339 or later. Editing the repository's settings therefore won't bring the folder back.

Settings that sessions need belong in `settings.json` inside the host config directory, the directory that the runner snapshots at startup and seeds each session from. Entries in `additionalDirectories` there must be absolute paths, so the colleague lists `/srv/shared/fixtures` rather than `../fixtures`. Self-hosted environments are in public beta on Team and Enterprise plans.